Moody's Credit MCP is an entry on the Claude marketplace, published at claude.com/marketplace/plugins/moodys-analytics. Its listing carries the tagline "Risk insights, analytics, and decision intelligence" and offers an "Add to Claude" link, through which it can be added to Claude. The same page describes the credit data it covers, the uses it is meant for and the tools it provides.